**Three Contrasts in Chainguard's Description of Mythos Vulnerability Hunting**

Chainguard's Claude Marketplace listing explains its vulnerability hunting service partly by saying what the service is meant to improve on. In the service, Mythos hunts for exploitable vulnerabilities using a harness, or test setup, that Chainguard provides. Three contrasts run through the description, and each is Chainguard's own claim.

**A running application versus static code alone.** Static code is code examined as written, without being executed. Chainguard's harness tests a running copy of the application instead of just static code. The company says this design targets "the bugs that live at runtime" and names three kinds that only show up in context: logic flaws, injection and resource exhaustion.

**Reproducible findings versus noise.** A false positive is a reported problem that turns out not to be real. Chainguard takes each finding and replays it in a fresh, isolated environment until it lands every time. By the company's account, this repetition eliminates false positives and security noise.

**A path to secure code versus a list of risks.** Under the heading "Fixes written for your code," Chainguard says its remediation recommendations are custom for each customer. They cover the customer's first-party code, meaning the code its own developers wrote, as well as the open source dependencies that the application relies on.

The contrasts connect in sequence: testing at runtime produces findings, replay establishes which of them are reproducible, and the reproducible vulnerabilities are the ones for which Chainguard builds recommendations.